The Klue connector for Claude has three tools that fall outside its card, battlecard, win-loss and deal groups. The Klue listing in the Claude marketplace gives their names as:

```
klue-answers_match-smart-answers
klue-content_search_klue_content
klue-content_report_data_gap
```

The first is the only listed tool with the prefix `klue-answers_`. The other two begin with `klue-content_`, a prefix they share with Klue's win-loss transcript and report tools.